Dmitri runs a file-sharing server on several instances with no shared storage. To remember progress between a question and its answer, he hands the client a string containing the folder being accessed and trusts it when it comes back. A colleague asks what stops someone from editing that string.

That string is `requestState`, part of the Multi Round-Trip Requests (MRTR) pattern in the Model Context Protocol (MCP) specification version 2026-07-28. The server puts its context there, and the client echoes it on retry. Clients MUST NOT inspect or modify it, but the value still travels through them. A malicious or compromised client could try to change it in order to alter the server's behavior, get around authorization checks, or corrupt the server's logic. For that reason servers MUST validate request state. Dmitri has to treat the returned value as attacker-controlled input before using the folder it names.